The v2 MCP client runtime in Claude Code, the only runtime on v2.1.323 or later, restricts where OAuth credentials for a Model Context Protocol server can go. Outside compatibility mode (`MCP_SDK_GENERATION=v1`), Claude Code sends them only to a token endpoint served over HTTPS or located at `localhost`, `*.localhost`, `127.0.0.1`, or `::1`. Sign-in fails for a server whose token endpoint uses `http://` anywhere else, such as a device on your local network.